**Q: Planning question: do MCP tunnels on Claude Platform need a cluster, and are they generally available yet?**

No on both counts. MCP tunnels on Claude Platform are in research preview, and you request access at https://claude.com/form/mcp-tunnels before trying them. As for infrastructure, the Docker Compose install deploys the tunnel stack as hardened containers on a single host, such as a VM, with Docker and Docker Compose installed. One machine is enough to get started. When you want availability beyond one machine, replicate the same configuration across multiple hosts. Claude Enterprise is covered separately, under MCP tunnels in Claude Enterprise.